A `curl` to a website succeeds or fails inside a sandbox pod depending on one setting of self-hosted Claude Managed Agents on Kubernetes. Under `closed`, it fails, as does `pip install`, and the sandbox has no DNS server. Under `gateway`, outside access runs through the egress gateway and covers only listed hosts. Under `publicInternet`, DNS and the public internet are open, which also lets code upload whatever data it can read. Your servers and the dispatcher stay reachable throughout. The setting is `egress.mode` in `cma-values.yaml`.